**Restoring files from a finished Python agent session (Claude Agent SDK)**

Once a run has completed and you hold its session ID and a checkpoint UUID, restoring files takes four moves: open a new `ClaudeSDKClient` that resumes the session, send an empty query to open the connection, start reading the response, and call `rewind_files()` before breaking out.

```python
options = ClaudeAgentOptions(enable_file_checkpointing=True, resume=session_id)

async with ClaudeSDKClient(options) as client:
    await client.query("")  # Empty prompt opens the connection
    async for message in client.receive_response():
        await client.rewind_files(checkpoint_id)
        break
```

Resuming a session that wasn't properly completed can produce the error "No file checkpoint found for this message".